**Q: My understanding is that vendor-ai-review goes beyond the "do they train on our data" question and also looks at things like audit rights and incident notices. Is that correct?**

Yes. The numbered steps of the vendor-ai-review skill, part of the ai-governance-legal plugin in anthropics/claude-for-legal, name nine topics for the term-by-term review: training on data, confidentiality of inputs, model changes, output IP, liability, incident notification, human review rights, use restrictions and audit rights. Training on data is only the first of them. For each term, the skill has Claude extract what the vendor's contract actually says and compare it with the position recorded under `## Vendor AI governance` in the team's practice profile. Those default positions come from the team's playbook, not from the skill.